People are downloading Amara's language-learning app after seeing her Snapchat ads, but she cannot tell how many go on to finish a first lesson, or whether installs are being credited to the right ads. What she has in hand are summary reports with totals.

Those totals are the right input for `snapchat-ads-app-measurement`, a skill in the Snapchat Ads – Automations.app plugin listed in the Claude marketplace. Working from aggregate reports, the skill reviews three areas of Snapchat Ads: app acquisition, the install-to-event funnel, and app attribution setup. The install-to-event funnel is the path from an install to a later event, which in Amara's case is the first lesson. The attribution setup bears on her question about credit. She adds the plugin to Claude and brings her aggregate reports to `snapchat-ads-app-measurement` for the review.